**Why the container stops after its session**

Seeing a self-hosted Claude Managed Agents (beta) container exit once it has handled its session is expected when each session gets a sandbox of its own. The container learned which session to serve at startup, from environment variables such as `ANTHROPIC_SESSION_ID` that the launching script passed in. It serves only that session. This is how a sandbox behaves when a spawn script starts it with `ant beta:worker run` as the image's entrypoint.